One finance dashboard at a public-transit trip planner has to pull Claude spend from two deployments: Claude Platform on AWS and Claude Models on Google Cloud (Anthropic managed). The developer has sketched a single `sk-ant-admin...` secret shared by both collectors.

Admin API keys work on neither platform, so each collector uses its own cloud's credentials.

On Claude Platform on AWS, requests go through Amazon's gateway, signed with the user's AWS credentials. OAuth tokens aren't accepted there either. For the beta usage and cost analytics endpoints, the IAM actions `ListAccountUsage` and `ListAccountCost` authorize the calls, and each request covers only the workspaces in its endpoint's region.

On Claude Models on Google Cloud (Anthropic managed), the usage and cost endpoints are called through the organization-level base URL with Google Cloud credentials. The only predefined role that grants their permissions is `roles/claude.admin`.